**Q: I'm new to MCP webhooks. Do I need a database for subscriptions, or can my server keep them in memory?**

That depends on the lifetimes you grant. SEP-3415, the MCP Events Extension proposal created 2026-10-05, treats the webhook TTL (time to live, returned as `refreshBefore` from `events/subscribe`) as the server's resource-control knob.

If you want in-memory soft state with cleanup driven by refreshes, grant short TTLs. Abandoned subscriptions expire, and after a restart clients resubscribe on their next refresh cycle. Durable-upstream event types recover the gap from the client's persisted cursor, while emit-only types lose those events.

Granting long TTLs means choosing to hold the state that long, so store it durably enough to honor the grant. A server that grants long or no-expiry TTLs MUST retain those subscriptions for the granted lifetime, including across restarts.